If you want to know what led Claude to raise an issue on your GitHub pull request, and how it confirmed that the problem is real, check the finding for an expandable explanation. In Claude's managed Code Review service, a finding carries one when the review recorded its reasoning. It starts out collapsed, under the title **Why this was flagged**.